The dcf-model skill in Anthropic's financial-services repository forbids two shortcut formulas in the sensitivity tables of a discounted cash flow (DCF) model: the linear approximation and the division shortcut.

```
// WRONG - Linear approximation
B97: =B88*(1+(0.096-0.116))    // Assumes linear relationship

// WRONG - Division shortcut
B105: =B88/(1+(E48-0.07))      // Doesn't recalculate full DCF
```

According to the skill, such formulas only apply simple math adjustments to another cell and never recalculate the DCF itself. The underlying relationships are not linear, so the values they produce are inaccurate.